**Diagnosing breakout room failures in the Zoom Windows Meeting SDK**

A null breakout room (BO) controller, with the SDK not initialized, is code 0 among the Zoom Windows Meeting SDK's breakout room errors, named `BOControllerError_NULL_POINTER`. An incorrect current status is 1, `BOControllerError_WRONG_CURRENT_STATUS`. A token that is not ready is 2, `BOControllerError_TOKEN_NOT_READY`, and missing privilege is 3, `BOControllerError_NO_PRIVILEGE`. The BO list accounts for two codes: 4 while it is uploading (`BOControllerError_BO_LIST_IS_UPLOADING`) and 5 when the upload failed (`BOControllerError_UPLOAD_FAIL`). Having no user assigned to a BO is 6, `BOControllerError_NO_ONE_HAS_BEEN_ASSIGNED`, and an unknown error is 100, `BOControllerError_UNKNOWN`. The Zoom plugin's Windows guide (anthropics/knowledge-work-plugins, v6.7.2.26830) documents them.